Priya, a front-end developer, has just moved her Claude Code work from the terminal to the Claude Desktop app. She keeps reaching for the mouse and has started a sticky note of key combinations that she discovers by accident.

She can throw the note away, because the Code tab (the part of Claude Desktop that runs Claude Code) has a built-in list. On her Mac, pressing **Cmd+/** shows every keyboard shortcut available in the Code tab. Her teammate on a Windows laptop gets the same list by pressing **Ctrl+/**. The shortcuts listed apply to the Code tab.